Daniel teaches an evening programming class and wants one complete message to show students how an application asks a server for New York's weather.

The fitting example is a `tools/call` request from the Model Context Protocol (MCP), version 2026-07-28, the method by which a client invokes a tool on a server:

```json
{
  "jsonrpc": "2.0",
  "id": "call-tool-example",
  "method": "tools/call",
  "params": {
    "_meta": {
      "io.modelcontextprotocol/protocolVersion": "2026-07-28",
      "io.modelcontextprotocol/clientInfo": {
        "name": "ExampleClient",
        "version": "1.0.0"
      },
      "io.modelcontextprotocol/clientCapabilities": {}
    },
    "name": "get_weather",
    "arguments": {
      "location": "New York"
    }
  }
}
```

He can walk through it in layers. The outer layer is JSON-RPC: `jsonrpc`, `id`, `method` and `params`. Inside `params`, the required `_meta` object carries the protocol version, the client's name and version, and an empty capabilities object. Beside it, `name` selects the `get_weather` tool and `arguments` passes the `location`. Students should notice that the `name` inside `clientInfo` identifies the client, while `params.name` identifies the tool.